**Q: I fixed the Ping email mapping for Claude yesterday and figured the regular sync would sort everyone out. People still can't log in. Do I just wait longer?**

Waiting won't help, because an incremental sync does not update existing records after an attribute mapping change. Claude Enterprise plans and Console organizations using SCIM provisioning need a full restart of the provisioning cycle. In PingOne, trigger a full provisioning cycle in the app's provisioning settings; you may have to disable and re-enable provisioning to force a complete re-push. In PingFederate, trigger a full sync in the outbound provisioning channel and check the logs. Either way, verify that the updated email values appear in the provisioning logs before you ask anyone to retry login.